**Questions to Settle Before Adding Read and Write Apple Notes to Claude**

*What is it, and where is it listed?*
Read and Write Apple Notes is an extension offered through the Claude marketplace on claude.com, where its page carries an "Add to Claude" link. With it, Claude can work with a user's Notes app on macOS by creating, reading, updating and listing notes.

*Does Apple back it?*
No. The marketplace page states that the extension "is not affiliated with or endorsed by Apple Inc." The word "Apple" in the title identifies the app that the extension works with and does not signal a relationship with the company.

*How does it operate on the Mac?*
The marketplace page says that it relies on macOS automation features.

*Is the user asked for permission?*
Yes, according to the same page. Explicit permission from the user is required, and it is given through macOS security prompts.

*Which apps does the permission statement name?*
It names Messages and Contacts, not Notes. The statement reads: "It uses macOS automation features to interact with the Messages app and requires your explicit permission through macOS security prompts before accessing Messages or Contacts." This differs from the description just before it, which presents the extension as a way for Claude to interact with the Notes app. The page does not explain the difference, so anyone reporting on the extension should quote the permission wording as written and point out that the stated purpose concerns Notes.